**Why commands can still run outside the Claude Code sandbox**

Requiring sandboxing through managed settings doesn't put every action inside the sandbox. Under an organization's Claude Code policy, certain tools and commands still run unsandboxed, and a developer can widen that set. Administrators should therefore not treat Bash sandboxing as a security boundary. The settings key that lets a developer take additional commands out of the sandbox is `excludedCommands`.